Every time Tomasz renames a parameter in his invoicing script, he forgets to update the hand-written JSON that describes the function to Claude. In the Anthropic Python SDK, the `@beta_tool` decorator removes that second copy: it inspects the function's arguments and docstring and extracts the JSON schema itself. Take `sum(left: int, right: int)` with the docstring "Adds two integers together." and an `Args:` section describing each argument. The decorator produces:

```json
{
  "name": "sum",
  "description": "Adds two integers together.",
  "input_schema": {
    "additionalProperties": false,
    "properties": {
      "left": {
        "description": "The first integer to add.",
        "title": "Left",
        "type": "integer"
      },
      "right": {
        "description": "The second integer to add.",
        "title": "Right",
        "type": "integer"
      }
    },
    "required": ["left", "right"],
    "type": "object"
  }
}
```

The opening docstring sentence became `description`, the `Args:` lines became the property descriptions, both integer arguments are listed in `required`, and `additionalProperties` is `false`.